**`progress`, `total` and `message` in MCP progress notifications**

`progress`, `total` and `message` describe the state of the work in a Model Context Protocol (MCP) `notifications/progress` notification, specification version 2026-07-28. `progress` is a required number giving the progress so far, and it should increase every time progress is made, even if the total is unknown. `total` is an optional number: the total number of items to process, or the total progress required, if known. `message` is an optional string that describes the current progress.

```json
{
  "progressToken": "oivaizmir",
  "progress": 50,
  "total": 100,
  "message": "Reticulating splines..."
}
```